**For my Managed Agents agent in PHP, I want its MCP tools and the agent toolset together, but with web fetch and web search off. How is that `tools` array written?**

Put both toolsets in one array. In the Claude PHP SDK, `defaultConfig` on the agent toolset sets the auto permission policy, and `configs` disables the two web tools. Under the auto policy a call can pause for your approval.

```php
$tools = [
    BetaManagedAgentsAgentToolset20260401Params::with(
        defaultConfig: BetaManagedAgentsAgentToolsetDefaultConfigParams::with(
            permissionPolicy: BetaManagedAgentsAutoPolicy::with(),
        ),
        configs: [
            BetaManagedAgentsWebFetchToolConfigParams::with(enabled: false),
            BetaManagedAgentsWebSearchToolConfigParams::with(enabled: false),
        ],
    ),
    BetaManagedAgentsMCPToolsetParams::with(mcpServerName: 'github'),
];
```

Pass it as `tools:` to `$client->beta->agents->create()`, next to an `mcpServers` entry named `github`. Import all of these classes from `Anthropic\Beta\Agents`. The code needs PHP SDK 1.0.0 or later, since earlier versions require `type:` on most `::with()` calls.